A cruise line turned its shore-excursion plugin off company-wide while itineraries are rewritten, yet the Mediterranean sales team can still use it.

In the Claude Enterprise Plugins API, installation settings control who can use an organization-owned plugin, and a group's setting overrides the organization-wide value for that group's members. Withholding the plugin from everyone takes two steps:

1. Set the organization-wide setting to `not_available`. A plugin that inherited its marketplace's default now has its own setting.
2. Read `GET /v1/organizations/plugins/{plugin_id}/installation_settings`, then remove every group setting listed or set it to `not_available`.

The writes use `POST` or `DELETE` on `/v1/organizations/plugins/{plugin_id}/installation_settings/{target}`. Send them one after another, never in parallel.

These steps are reversible: removing the organization-wide setting later returns the plugin to the marketplace default. One gap remains. A plugin that is already in a Claude Tag Bundle keeps loading there.